A general counsel has a finished timeline and is about to forward it to someone outside her team. Several entries were lifted from privileged memos. Is sending it harmless? The `/chronology` skill in Anthropic's claude-for-legal repository warns that it may not be. Extracting content from a privileged document into a chronology that later gets shared can risk waiver.

The skill presents this as a risk and not a certainty. The outcome depends on who receives the chronology and under what doctrine, and common-interest, joint-defense, Kovel and work-product protections may apply. It states that waiver analysis is fact-specific, so it offers no blanket answer. Its instruction is direct: "get counsel sign-off before distributing." The general counsel should obtain that sign-off before the timeline goes out.